To let the API's default effort apply to a supported model rather than the default Claude Code would choose, have Claude Code leave the effort level out of its requests. A sign of this state is that the header and footer of the session show no effort level. You get there by launching `claude` from a shell where the environment variable `CLAUDE_CODE_EFFORT_LEVEL` is exported with the value `unset` or the equivalent value `auto`:

```bash
export CLAUDE_CODE_EFFORT_LEVEL=unset
```